**A Claude Code plugin hook that errors on an option reference**

A plugin hook that inserted option values into a shell command before Claude Code v2.1.207 now fails with an error rather than running. Substitution in shell form, where `args` is absent and a shell interprets `command`, ended with that version. It remains available in exec form, where `args` is present: values go into `command` and every `args` element as plain strings that never pass through a shell. The references affected are those written as `${user_config.*}`.